A legal operations manager spent last quarter writing down who gets called for which problem, and he dreads retyping it all into a setup chat. The privacy-legal plugin (anthropics/claude-for-legal) is designed to spare him that. Its cold-start-interview skill tells Claude to assume the answer already exists somewhere: a company description, playbook, escalation matrix, style guide, handbook, jurisdiction list or matter portfolio.

When a question asks for information of that kind, the skill has Claude prompt for a link or a paste before asking the user to type from memory. The default ask for anything longer than a sentence is "Paste a link or a doc, or give me the short version." So the manager can paste his escalation matrix. The skill's reasoning is that an interviewer who makes people retype what they have already written "has failed the first job of an interviewer."